**Live mount or synced copy: memory under `/mnt/memory/`**

What a Claude Managed Agents (beta) session sees under `/mnt/memory/` is either a live FUSE mount or a downloaded copy that syncs periodically. The live mount, at `/mnt/memory/<name>/`, is what Anthropic provides for a `memory_store` resource in `cloud` environments. The copy, at `/mnt/memory/<store-name>/`, belongs to `self_hosted` environments, where your infrastructure runs the tools. The component that downloads and syncs it is the SDK's `EnvironmentWorker` (Python, TypeScript or Go).